**I think I pasted a truncated token into a vault credential. When will Managed Agents tell me?**

You'll find out when a session tries to use it. Claude Managed Agents (beta) stores vault credentials exactly as you provide them and doesn't validate them until session runtime, so the create call accepts a cut-off token. During the session, the bad value surfaces as an authentication error or as a downstream error from the service being called. That error is emitted, but it doesn't block the session, which continues running. This applies to all credential types, MCP and environment-variable alike. Watch the session's emitted errors to catch it. Because secrets are write-only, you can't read the stored value to inspect it, but you can update the secret value on the existing credential.